# Recipe: building a connector and product usage table

An administrator wants one table showing which connectors and Claude products their Claude Enterprise organization uses. The Claude Enterprise Analytics API supplies the data, and four of its conventions shape the code.

**Group by the returned connector name.** Names are normalized across sources before they reach the connector usage endpoint. A connector that one source calls `mcp-atlassian`, another `atlassian_MCP`, and a third `Atlassian MCP server` comes back as `atlassian`. Any lookup table of display labels should be keyed on the normalized form.

**Include unified usage.** Chat and Cowork unified puts Cowork's features inside claude.ai chat, and most of its activity belongs to the product value `chat_cowork_unified`, not to `chat` or `cowork`. Connector, skill, and plugin usage and user activity all expose it through `chat_cowork_unified_metrics`. Activity summaries use `chat_cowork_unified_daily_active_user_count`, `chat_cowork_unified_weekly_active_user_count`, and `chat_cowork_unified_monthly_active_user_count`.

**Detect unused products by their counts.** Testing whether a product's metric object exists reveals nothing, since objects such as the Cowork or Office Agent metrics on a user-activity record are always there. An organization that never uses the product gets zeros. Chat and Cowork unified is the one exception: where a deployment does not offer it, its fields are missing from the response.

**Show unavailable values differently from zero.** A single field inside one of these objects can be `null`, meaning that no value is available. For instance, `distinct_skills_used_count` in `chat_metrics` is `null` when user activity is filtered by project. In Python:

```python
def cell(value):
    return "n/a" if value is None else str(value)
```

The function prints `0` for a real zero and `n/a` for `null`.